**Questions and answers: retention and eligibility for async tools in Claude Managed Agents**

Async tools, a beta feature, let a Claude Managed Agents agent go on working and replying while its built-in, MCP and custom tool calls run. The questions below cover how data is treated when you use them.

**Do async tools qualify for zero data retention?**
In general they don't. Zero data retention, or ZDR, is listed as not eligible for this feature. The sole exception is for self-hosted Managed Agents under Legacy ZDR.

**How long does a session's transcript last?**
It lasts until you delete it. Managed Agents sessions hold state, and a session created with `async_tools` set to `{"type": "enabled"}` follows the same rule as the rest.

**Are async tools eligible for HIPAA?**
No. The feature's HIPAA status is not eligible.

**Would a different Managed Agents sub-feature change the HIPAA answer?**
It would not, because the ineligibility extends to all Managed Agents sub-features.

**Does the Legacy ZDR exception extend to HIPAA?**
The exception for self-hosted Managed Agents is stated for ZDR. The HIPAA status is stated with no exception.

**Which endpoints do these terms cover?**
There are three: `/v1/agents`, `/v1/sessions`, and `/v1/environments`. Async tools are switched on at session creation, yet the ZDR and HIPAA terms name the agents and environments endpoints too.